Paths on the host and paths in the container don't match, which confuses a developer wiring Claude to a comic shop's private pull-list server. Her certificate is at `./data/tls.crt`, yet the config says `/data/tls.crt`.

Two read-only mounts explain it in the quickstart for MCP tunnels on Claude Platform (research preview):

```yaml
  mcp-proxy:
    image: us-docker.pkg.dev/anthropic-public-registry/images/mcp-proxy@sha256:d243d30642d39857a0579e465cb3b9bf3ae7c1141e83143bb6856777a31467a5
    volumes:
      - ./config/mcp-proxy.yaml:/etc/mcp-gateway/config.yaml:ro
      - ./data:/data:ro
```

The proxy's config file appears in the container at `/etc/mcp-gateway/config.yaml`, and the `data` folder appears at `/data`. The TLS settings therefore use container paths:

```yaml
tls:
  cert_file: /data/tls.crt
  key_file: /data/tls.key
```

The long `@sha256:` suffix pins the proxy image by digest. The other tunnel container is pinned the same way, as `cloudflare/cloudflared@sha256:0e56c13c7058fcef9c4f0e7d83372f82330548dbf8f8b366f3d8b506526d93b2`.